A Java genealogy helper continues its chats by sending `thread` on each request. After the developer adds automatic retries on a second model, a refused follow-up question ends in an error and no answer arrives.

Two Claude API features are in conflict here. A message thread keeps one model. The Java SDK's client-side fallback middleware (beta), `BetaRefusalFallbackInterceptor`, retries a refused request by changing `model`, and it leaves `thread` on the request. The retry of a continue request therefore names a different model in the same thread and fails with `thread_fingerprint_mismatch`.

The fix is to send requests without `thread` when this middleware handles them. The behavior is the same in the Python, TypeScript, C#, Go, PHP, and Ruby middleware. Code that uses the SDK's tool runner needs a check too, because the runner uses a thread by default and it has to be turned off.